**I ran a `quickdesign meta` command and got `No valid Meta access token found`. I assume there's a login subcommand I can run in the terminal to sort this out?**

No, the terminal can't fix this one. Linking Meta to QuickDesign is an OAuth step done in the QuickDesign app, and the QuickDesign CLI has no flow for it. Open app.quickdesign.io/deploy-meta, complete the "Connect Meta" step, and then retry your command. The connection is a prerequisite for the whole `quickdesign meta` group: every subcommand, whether it publishes ads or only reads analytics, needs your Meta (Facebook) account connected to QuickDesign.